**Connection state cannot shape an MCP server's tool set**

Suppose a server author wants a new tool to appear on one connection only, or to show up because an earlier request on that connection was made. The Model Context Protocol (MCP), version 2026-07-28, forbids both with a MUST NOT. Offering no tools at all, changing the set as time passes, and varying it with the request's authorization are all allowed. These rules bind every server that declares the `tools` capability, which MUST report the tools currently available to the requesting client in its response to `tools/list`.